# Deprecated Versus Conditionally Unsupported: Two Warnings in Zoom's Electron SDK Docs

"Deprecated and Contradictions" is a troubleshooting page in the Electron part of the Meeting SDK skill in the Zoom plugin for Claude (`partner-built/zoom-plugin` in the GitHub repository `anthropics/knowledge-work-plugins`). It draws on crawled Zoom docs and the provided SDK package context to list four issues. Two concern tooling: conflicting Electron version guidance and a Python build toolchain caveat. The other two, deprecated modules and feature availability caveats, concern the SDK modules that application code uses, and the plugin gives them different remedies.

| | Deprecated modules | Feature availability caveats |
|---|---|---|
| Where the plugin observed it | The crawled API reference | Multiple module docs |
| What the warning looks like | Deprecation marks | "not supported" notes |
| What it covers | Several areas, including webinar and some setting-related modules | Features whose support depends on platform, account or meeting context |
| Advice from the plugin | Avoid new dependencies on these modules | Gate feature use with runtime capability checks |
| Further advice | Isolate behind adapter interfaces if legacy support is required | Fail gracefully |

The remedies act at different moments. Advice on deprecation shapes design: a developer decides not to build new work on a flagged module, and wraps it in an adapter interface (an intermediate layer that the rest of the app calls) only when legacy support demands it. Advice on availability shapes behavior during execution. Since support varies with platform, account and meeting context, the app tests for the capability as it runs and copes cleanly when the feature is unavailable.